**Q: I'm new to this. My Android phone is paired and connected over ADB. What do I type to launch my Zoom Video SDK Flutter app on it?**

Use `flutter run` and point it at your phone. The Flutter setup guide in the Zoom plugin's Video SDK skill, from the partner-built Claude plugin in Anthropic's knowledge-work-plugins GitHub repository, gives this command for use once the phone is connected through ADB (Android Debug Bridge):

```bash
flutter run -d <device-id> --debug --no-resident
```

Replace `<device-id>` with your phone's identifier. The guide's command also passes the `--debug` and `--no-resident` flags. If Flutter is not on PATH in your Windows shell, type the full path to `flutter.bat` in place of `flutter`.